An office manager at a small architecture firm has years of scanned permits, slide decks and spreadsheets, and she wants Claude to work with their contents as clean data. She asks whether the Claude marketplace on claude.com has anything for this, and what she needs before she can start.

One listing there fits her problem: Unstructured Transform, a plugin that turns real-world documents into clean, structured, AI-ready data. Its tagline reads "Turn any document into AI-ready structured data." The listing has an "Add to Claude" link, and using the plugin requires a free Unstructured account, so she needs to have one. For details beyond the listing, the documentation is at docs.unstructured.io/transform.